Closed matters remain in the `matters/` folder of the Litigation Counsel Plugin (`litigation-legal` in the anthropics/claude-for-legal repository), yet they do not appear in an active rollup unless requested. Counsel who want a portfolio view that covers closed matters too add a flag to the command. The default behavior that leaves them out belongs to `/portfolio-status`, and the version that includes them is:

```
/portfolio-status --all
```